**I changed `seed` and `frequency_penalty` on my OpenAI SDK requests to Claude. Are they being applied? What else might be dropped?**

Neither is applied. Anthropic's OpenAI SDK compatibility layer, which lets OpenAI SDK code call the Claude API, ignores both. The simple request fields that it ignores are:

- `seed`, `presence_penalty`, `frequency_penalty`, `logit_bias`
- `logprobs`, `top_logprobs`
- `metadata`, `user`, `store`, `service_tier`
- `audio`, `modalities`
- `prediction`, `reasoning_effort`

Setting any of these has no effect, so don't count them as variables in a model comparison. On the response side, `logprobs` and `service_tier` always come back empty.